# Worked example: one Claude Code goal from start to removal

A developer wants the authentication tests fixed and sets a bounded completion condition in Claude Code:

```text
/goal all tests in test/auth pass, or stop after 20 turns
```

After each turn, an evaluator model checks the condition. The early verdicts are "not yet met", so Claude keeps working and treats each reason as guidance for its next turn.

Partway through, Claude answers the evaluator several turns in a row without using a tool. Claude Code halts the loop and returns control to the developer, with the goal still set. She sends a prompt pointing at a failing test, and evaluation resumes after it.

Later the terminal shows `Goal ended by its own stop rule`. The 20-turn limit was reached. A "met" verdict clears the goal in two situations, and the transcript records which one applies: the goal was achieved, or it ended at a limit in its condition. Here it was the limit, so the work may be unfinished. She reads the reason under the message, sees what remains, and sets the goal again with a new limit:

```text
/goal all tests in test/auth pass, or stop after 10 turns
```

A few turns in, she decides to finish by hand and removes the goal before it resolves:

```text
/goal clear
```

Claude confirms with `Goal cleared:` followed by the condition. Running the command once more prints `No goal set`, since nothing is active. Typing `/goal stop` or `/goal cancel` would have worked as well, because `stop`, `off`, `reset`, `none`, and `cancel` are all aliases for `clear`. Starting a new conversation with `/clear` also removes an active goal.